Identifying an Anthropic telemetry destination in Terraform relies on `id` (`tdst_...`) and `display_name`, which is null if no name was given. Timestamps are in `created_at` and `updated_at`, and the endpoint is described by `endpoint_url` and `header_names`. Whether it receives deliveries is in `state`, its trace settings in `traces`, its coverage in `workspaces`, and recent delivery results in `delivery_health`. All of these are read-only attributes of the items that the `anthropic_beta_telemetry_destinations` data source of the Anthropic Terraform provider returns.